**An action is blocked after an MCP server drops**

An action in Claude Code can be blocked because the MCP server behind its guarding hook lost its connection or its session. Version 2.1.353 (December 18, 2026) introduced that outcome for some cases, not every one. It applied to hooks of the `mcp_tool` kind. To have the guarded action proceed despite the loss, set `"onFailure": "continue"` on the hook.